A consultant has just edited the project file in his clone of tau2-bench, Sierra's tool-use benchmark, removing an optional group of packages so that `uv` could resolve. He wonders what else to do before retrying, and whether to check the change in.

Two instructions in the τ-bench setup guide for Anthropic's "Picking the Right Model" workshop cover this. First, after any edit to `pyproject.toml`, delete the stale `uv.lock`, the lock file uv keeps, and only then re-run `uv sync`. Second, do not commit the edits. The guide describes them as local workarounds, not upstream fixes.

Both instructions apply to each edit the guide suggests for uv resolution failures: narrowing `requires-python` to `">=3.12,<3.13"`, or deleting an unused extra such as `voice` and removing it from the `all = [...]` meta-extra.